**"anyone can read its repository" in `main.log`**

The `main.log` message "anyone can read its repository" appears in Claude Desktop on 3P for a git plugin marketplace, a `marketplace.json` plugin catalog hosted in a git repository. It means that the marketplace entry has a credential while the repository itself is public. When the marketplace is unpinned and this message is logged, Claude Desktop installs nothing and updates nothing from it automatically. Users don't lose the plugins that they already have, and they can go on installing and updating plugins themselves.